# The first month of the `ant` CLI

Anthropic's command-line tool is called `ant`, and its code lives in the anthropics/anthropic-cli repository. Version 1.0.0, the initial release, came out on 2026-04-08. The releases that followed in April 2026 extended the tool in two directions: wider coverage of the Claude API, and better behavior at the terminal.

On the API side, version 1.2.0 (2026-04-16) added support for the claude-opus-4-7 model, for token budgets and for `user_profiles`. One week later, version 1.3.0 (2026-04-23) added support for the Memory public beta of Managed Agents, a product abbreviated as CMA.

Version 1.3.0 also carried three changes to the command-line experience itself:

1. **Raw output.** A new option, `--raw-output`, with the short form `-r`, printed raw strings, meaning strings that are not formatted as JSON.
2. **Interactive browsing.** Retrieve and list commands began to default to the interactive explore format. The default applied only when the CLI was connected to a TTY, that is, a terminal.
3. **File input.** When reading input from files, the CLI started sending the filename and the content type.

The first two changes serve different situations. The explore format suits a person who runs a list command by hand and looks through the results. The `-r` option suits a case where a plain string is wanted in place of JSON.

Fifteen days separate 1.0.0 from 1.3.0. An installation that dates from the initial release therefore predates claude-opus-4-7 support, the Memory public beta and all three terminal changes.